https://portal.anthropic.com is the address of Anthropic's Verification Portal, where cloud accounts are linked to an organization. Not everyone signs in there directly. If your Claude Console sign-in goes through AWS or Google Cloud, open the Console's Grants or Programs page at https://platform.claude.com/settings/grants and click **Open Verification Portal** instead.